Priya runs a small candle company and keeps wondering whether her sales numbers count as healthy, worrying or alarming. Anthropic's small-business plugin, in the GitHub repository anthropics/knowledge-work-plugins, includes a skill called growth-pulse with a reference file for this question: `small-business/skills/growth-pulse/reference/thresholds.md`. The file sets status cutoffs, marked green, yellow or red, for five views of a business: channel trend, funnel conversion, campaign return, product performance and customer sentiment.

The cutoffs are SMB defaults, meaning starting values for small and medium businesses, and the file says they should be tuned to the owner's actual targets. If Priya's goals differ from a default, the default is the number to change. In Claude Code, the plugin installs with two commands:

```bash
claude plugin marketplace add anthropics/knowledge-work-plugins
claude plugin install small-business@knowledge-work-plugins
```